A developer at an agricultural co-op has drafted two long build files, one per container, to make the grain-pricing integration trust the office's TLS-inspecting proxy. A much shorter file does the job.

For MCP tunnel images in Claude Enterprise, one four-line Dockerfile adds the forward proxy's certificate authority (CA) certificate:

```dockerfile
# check=skip=InvalidDefaultArgInFrom
ARG IMAGE
FROM ${IMAGE}
COPY --chmod=644 forward-proxy-ca.crt /etc/ssl/certs/forward-proxy-ca.crt
```

The file goes in the same directory as `forward-proxy-ca.crt`, which holds the certificate in PEM format with no private key and no other CA. The base image arrives through the `IMAGE` build argument, so the same Dockerfile serves both `tunnel-gateway` and `tunnel-client`. The developer passes `--build-arg IMAGE=` to `docker build`, followed by the published image reference and its verified digest. The last line places the certificate in `/etc/ssl/certs/` with mode 644.